**`budget_reached` and workflow runs**

`budget_reached` is the stop reason of a Claude Managed Agents session (beta) that went `idle` at its budget. While it holds, a `user.message` returns 400 until you raise or remove the budget. Workflow runs, the background programs an agent writes to run many agents, are stopped or continued by messaging the agent, so the budget change has to come first. The change has a second effect: it resumes the runs that the budget paused. A run that an interrupt also paused is the exception and doesn't resume from the budget change.